A design in Claude Design, the feature that creates designs, interactive prototypes, and one-pagers through chat with Claude, is a canvas of artboards. Each artboard holds layers, and text, shapes, and images are examples of layers. Layers can be nested, meaning one layer can hold other layers inside it. The structure therefore runs from the canvas to its artboards, from an artboard to its layers, and from a layer to any layers it contains.